**We run Santa on our Mac fleet. Which identifiers do I need for a rule that lets Claude Desktop's helper run and doesn't break at every update?**

Create a `TEAMID` allow rule for `Q6L2SF6YDW`. In Santa, that rule covers the Claude Desktop agent helper, the binary behind chats, tasks, and Code sessions, across version updates. On macOS the helper is Developer ID signed and notarized, with these identifiers:

- Team ID: `Q6L2SF6YDW` (Anthropic PBC)
- Signing ID: `com.anthropic.claude-code`

Because the rule matches the signing identity, it doesn't depend on the helper's path, which contains a build folder whose name changes between builds.